Three fields carry a generated Claude Code plugin agent before it is written to a file. One gives the agent its name, such as `code-quality-reviewer`; one describes when to use the agent; and one holds its system prompt. They are spelled `identifier`, `whenToUse` and `systemPrompt`, and together they form the JSON object that Claude is asked to return in the AI-Assisted Agent Generation Template of the plugin-dev plugin.